**Four Opus, two each of Fable, Mythos and Sonnet, one Haiku**

Claude Opus 4.7, 4.8, 5 and 5.5, Claude Fable 5 and 5.1, Claude Mythos 5 and 5.1, Claude Sonnet 5 and 5.5, and Claude Haiku 5.5 form a set of 11. With any of them, a long chat can keep accepting turns while a summary of its earlier messages is prepared. The set is what Amazon Bedrock, as distinct from Amazon Bedrock (bedrock-runtime), lists for background compaction, a Messages API feature in beta that needs the `compact-2026-09-04` header.